`_meta["anthropic/maxResultSizeChars"]` is an annotation for MCP (Model Context Protocol) tools that Claude Code began supporting in version 2.1.91 (April 2, 2026). It acts as an override for MCP tool result persistence and goes up to 500K. With it, larger results, database schemas for example, can pass through without being truncated.